Webflow's MCP server is the connection that lets Claude work directly in a user's Webflow site. Claude works with this server, and Webflow's Claude Marketplace listing describes the result: users can build, manage, and optimize their sites "with context, control, and governance." Webflow itself is a platform on which marketers, designers, and developers build websites.